**Q: What is `getting-started` for in the Bing Webmaster Tools by Markifact plugin? I can't tell whether I need it.**

A: It is the teaching component of the plugin. According to the listing in the Claude marketplace, `getting-started` explains how to use the Markifact plugin to discover and run marketing operations, select connections and accounts, and work with files. The listing says to use it "for onboarding or guidance on the plugin's workflow," so it suits someone who is new to the plugin or wants help with how it operates. Work in Bing Webmaster Tools itself, such as crawl stats, Bing keyword research or sitemap submission, is described under the plugin's other component, `bing-webmaster`.